Cost amounts returned by the Usage and Cost Analytics API, including in its beta reports by claude.ai project and project tag for Claude Enterprise, are expressed in cents and typed as decimal strings. An `amount` of `"86400.000000"` therefore equals $864.00 USD. To get dollars, parse the string as a number and divide by 100. The `list_amount` field in the same row follows the same format.